A freelance developer has inherited a client's online shop and barely knows its layout. Earlier in her career she lost an afternoon hunting for a bug at a spot where no such code existed, and she wants each reported problem to lead straight to the right place.

The Claude Security plugin for Claude Code makes this a rule in `report-spec.md`, the file governing its report `CLAUDE-SECURITY-RESULTS.md`: every finding cites a real `file:line`. The citation sits in the finding's **Where.** line, as in the spec's example:

```markdown
**Where.** `api/app.py:3` in `get_user` — CWE-89
```

The spec's reasoning is that a finding pointing at the wrong line costs the reader more than a missed finding does, because the reader loses trust in the rest of the report while chasing it.